**Q: Which skill in Claude Cowork scores how healthy a customer account is?**

That is `/pipeline-review`, a skill that comes with the Sales plugin for Claude Cowork. It scores account health from four things: product usage, support tickets, NPS survey responses and the account's success plan. Add the Sales plugin to get it. If your admin manages plugins and Sales isn't available to you yet, you can still ask Cowork for an account health summary in a plain prompt that names those same four sources.